**Flat discount, per-model rates, or both**

A contract might give one percentage off everything, set specific prices for certain models, or do both. Claude Code v2.1.242 or later can report spend for each case through the managed `modelPricing` key: `multiplier` handles the flat adjustment and `overrides` holds the per-model rates. Below, Sonnet 4.6 gets sample contracted rates, and the 0.85 factor then takes 15% off all figures, including those for Sonnet 4.6.

```json
{"modelPricing": {"multiplier": 0.85, "overrides": {"claude-sonnet-4-6": {"input": 2.4, "output": 12, "cacheRead": 0.24, "cacheWrite": 3}}}}
```